**Does every 409 from the Claude IP allowlist endpoint mean my version is stale?**

I got `ip_allowlist_busy` and my code treated it as a version conflict.

**Answer:** No, the Claude API's beta Replace IP Allowlist endpoint (`POST /v1/organizations/ip_allowlist`) has two 409 codes, found in `error.details.error_code`. Yours, `ip_allowlist_busy`, means other changes to the organization were in progress, so nothing was saved. The remedy is to repeat the request.

The stale-version case is `ip_allowlist_version_mismatch`: the list changed after you read `ip_ranges_version`, and you need to read it again, reapply your change, and send the new version. Branch on the error code rather than on the status alone, because the two call for different handling.